The Claude Console enables header injection only on the `environment_variable` vault credentials it creates for Claude Managed Agents (beta). Injection here means replacing the sandbox's placeholder with the real secret in an outbound request. A client that puts the secret in the body, as in a form-encoded token request, therefore sends the literal placeholder, and the service answers with its own authentication error. Body injection can be enabled in the Console form during creation, or afterward by updating the credential with `{"injection_location": {"body": true}}`.